A researcher pasted her API key into the project's settings file and assumes the command that creates the agent will pick it up from there. In the assistant-ui × Claude Managed Agents quickstart (anthropics/claude-quickstarts) it won't: `ant apply`, the provisioning command of the `ant` CLI, does not read `.env`.

There are two ways to authenticate. The shorter one is a single login, which the SDK and the CLI share:

```bash
ant auth login
```

The other uses an API key in two places. Export `ANTHROPIC_API_KEY` in the shell, and also put it in `.env` for the app. The file is created from the template:

```bash
cp .env.example .env
```

She had done only the second half, so she still needs to export the key or run the login once.